**Retry logic for the Claude API in Java: `e.errorType()` won't assign to an `ErrorType` variable. What am I missing?**

The method returns `Optional<ErrorType>`, a wrapper that may be empty, so the compiler rejects a direct assignment. Catch `AnthropicServiceException` (package `com.anthropic.errors`) around the call and unwrap the value with `.ifPresent(...)`:

```java
try {
    client.messages().create(params);
} catch (AnthropicServiceException e) {
    e.errorType().ifPresent(type ->
        System.out.println("Error type: " + type)
    );
}
```

Inside the lambda, `type` holds the classification of the failure. `RATE_LIMIT_ERROR` and `OVERLOADED_ERROR` are two of the values it can take, and there are others. Your retry code can branch on `type` at that point, since `errorType()` exists in the Claude Java SDK for programmatic error classification.